**What `file_id` solves and what it leaves open**

`file_id`, the Files API reference on the Claude API, holds content's bytes stable from turn to turn. It suits content that would otherwise drift, such as a URL fetched again or an upload encoded again. Stability matters for preserved thinking, which on models such as Claude Mythos 5.2 requires earlier messages to match when `thinking` blocks are replayed. The reference has no effect on size: an image costs as many tokens by `file_id` as otherwise, so it cannot serve as an image cap.